Sofia reviews a large monorepo with Claude Code running on WSL. She tends to ask broad questions such as "find the login code", and the results arrive slowly and seem to leave things out.

On WSL, disk read penalties from working across file systems can make Claude Code return fewer matches than expected. One remedy needs no setup: she can submit more specific searches. Naming a directory or a file type reduces the number of files Claude Code has to search. Two prompts of this kind are:

- "Search for JWT validation logic in the auth-service package"
- "Find use of md5 hash in JS files"

The first restricts the search to one package, and the second restricts it to one file type.